**Q: I keep seeing "MCP app" next to "MCP server." Is that a different kind of thing?**

An MCP app is a server with one addition. The `build-mcp-server` skill, part of the mcp-server-dev plugin in anthropics/claude-plugins-official, describes an MCP (Model Context Protocol) app as a remote HTTP MCP server plus UI resources. Those resources are interactive widgets rendered in chat, such as pickers with search, charts, live dashboards and visual previews. The skill says the widgets are built once and render in both Claude and ChatGPT.

MCP apps are usually remote. The exception is when the UI needs to drive a local application. In that case the skill says the app can ship as MCPB, a local MCP server packaged together with its runtime.